A Go service behind a farmers' market directory needs vendor blurbs from Claude Opus 4.6. Its machines already have AWS credentials, and the developer would rather not pass keys around by hand.

Anthropic's Go SDK has a `bedrock` subpackage for Amazon Bedrock's `bedrock-runtime` endpoint. Its `WithLoadDefaultConfig` option uses the default AWS credential provider chain:

```go
import (
	"context"

	"github.com/anthropics/anthropic-sdk-go"
	"github.com/anthropics/anthropic-sdk-go/bedrock"
)
// ...
	client := anthropic.NewClient(
		bedrock.WithLoadDefaultConfig(context.Background()),
	)

	message, _ := client.Messages.New(context.Background(), anthropic.MessageNewParams{
		Model:     "global.anthropic.claude-opus-4-6-v1",
		MaxTokens: 256,
		Messages: []anthropic.MessageParam{
			anthropic.NewUserMessage(anthropic.NewTextBlock("Write a blurb for a honey stall.")),
		},
	})
```

The `global.` prefix selects the global endpoint, which routes dynamically to regions with capacity.

The SDK version matters here. Models numbered 4.6 or lower don't support API version `2026-10-21` on Bedrock, and the latest SDK sends it by default, so requests can return a 400 error. The developer should pin the last major SDK version before `2026-10-21`.